Three Opus models, two each from the Fable, Mythos and Sonnet families, and one Haiku model can carry a conversation forward on Amazon Bedrock while a custom tool spends minutes on a build or test run. By version, they are Claude Opus 4.8, 5 and 5.5; Claude Fable 5 and 5.1; Claude Mythos 5 and 5.1; Claude Sonnet 5 and 5.5; and Claude Haiku 5.5. These 10 make up Amazon Bedrock's support for async tools on the Messages API.